**Two folders of prompts, two starting points**

A wine-club app keeps its prompts in two folders. The tasting-note prompts run on Claude Opus 5.5. The shipping-email prompts were written for an older model and never revisited. The developer wants both on Claude Opus 5.6 (`claude-opus-5-6`) and is tempted to paste every suggested snippet into all of them.

The recommended migration is much smaller. Prompts that run on Claude Opus 5.5 stay as they are, and a prompt changes only where the developer actually sees a behavior that the Claude Opus 5.6 prompting guide describes, such as replies going over a word limit. So the tasting-note prompts move unchanged, and she watches the results.

The shipping-email prompts predate Claude Opus 5.5, so their first step differs: she reads the Claude Opus 5.5 prompting guide before turning to the newer one.